**GitHub proxy repository scope in Claude Code cloud sessions**

The GitHub proxy, which carries GitHub operations in Anthropic-hosted Claude Code cloud environments, serves GitHub API requests for the repositories attached to the session. An API request for a different repository receives a 403 whose message starts with `GitHub access to` and contains `is not enabled for this session`. Source archives follow the same rule: fetching one over a `github.com/{owner}/{repo}/archive/` or `codeload.github.com` URL returns that 403 when the repository isn't attached, even if it is public.